**Saved session with a stored edit**

A stored edit is a change to earlier history that has been saved into a session, causing the Claude API's preserved-thinking check to fail on every request. Two remedies apply: send `prefix_mismatch_behavior: "drop_block"` with the `thinking-binding-controls-2026-08-01` beta, or strip the invalid `thinking` and `redacted_thinking` blocks. Thinking produced from then on remains valid provided nothing before it changes again. The edit's origin still has to be found, or new sessions will hit it.